# Worked example: confirming that Sealed Safety Data reaches your bucket

An engineer on Claude Platform has just selected an Amazon S3 bucket for a workspace that had none. The bucket is customer-owned storage, the Enterprise Frontier Safeguards (EFS, beta) feature that keeps Sealed Safety Data in the customer's cloud account. No other workspace writes to this bucket. The times below are illustrative.

**10:00.** The save succeeds, and the bucket shows **Active** under **Storage destinations** in the Claude Console. She doesn't treat that as proof, because the status can appear before the change takes effect and says nothing about whether objects are arriving.

**10:02.** Her first test request to the Messages API, which contains no sensitive data, returns a 503 with code `storage_not_ready`. She tries again a minute later. A first bucket usually takes effect within 10 minutes, although a longer wait is possible.

**10:08.** New objects show up in the bucket. The prefixes to watch are `slab/` and `safeguards-data/slab/`.

**10:08 to 10:18.** She sends only test requests for another 10 minutes. Anthropic's servers pick up the change at different moments, so Sealed Safety Data might still go to Anthropic-managed storage until this wait is over.

**Up to 12:00.** The save also turned off Anthropic Human Review. That part can take as long as 2 hours, during which Anthropic's review team might still review this workspace's data.

Two variations would change her steps. Had another workspace already been sending data to the bucket, fresh objects wouldn't have confirmed this change, and she would have asked the Anthropic account team before sending real traffic. Had both prefixes shown nothing new by 14:00, 4 hours after the change, she would have contacted that team.